**I keep seeing "Fundraise Up for Donors" in the Claude marketplace. Is that a tool for charities to manage their fundraising?**

Going by its listing, it is aimed at the giving side. Fundraise Up for Donors is a plugin in the Claude marketplace, and its tagline reads "Give to a nonprofit without leaving the conversation." The listing describes its purpose as giving your AI assistant access to nonprofits that are on the Fundraise Up platform. The nonprofits it reaches are therefore the ones on that platform, and the person it addresses is someone who wants to donate while talking with the assistant.